**The four "Degrades" stoppage fields**

In the claude-for-manufacturing plugin's downtime record, each field has a behavior label such as Required, Optional or Degrades. Four stoppage fields are labelled Degrades: `ended_at`, `duration_minutes`, `reason_code` and `shift`. A null `ended_at` means the machine is still down, not that the stoppage had zero duration. `reason_code` holds the plant's own code and is not remapped to a canonical set. `shift` is resolved against the site's shift pattern and day boundary.

```yaml
ended_at: null
duration_minutes: null
reason_code: MECH-04
shift: "1"
```